A manuscript-editing tool loads whole novels and runs close to the edge of Claude's context window. Its developer is about to let a slow style analysis run while Claude keeps editing, and wonders whether the setup takes up any hidden room.

The fit is async tools on the Claude Messages API, which need no beta header of their own. They require declaring the wait tool in `tools`. Claude calls that tool when it has nothing else to do or say until a result arrives. With it declared, the API might add a short paragraph to the system prompt. That paragraph doesn't count toward input tokens, yet it does use some of the context window, so a tightly packed conversation needs a little margin. The text that the API adds to running results and late results works differently: it is counted toward input tokens. The developer writes and parses none of it.